Finding the Anthropic Workspaces that are attached to particular user profiles takes a filter of up to 10 profile IDs, each written as `uprof_...`. In the Anthropic Terraform provider, that filter is the `user_profile_ids` argument of the `anthropic_beta_workspaces` data source. Two limits come with it. Paging has to move forward using `after_id`, because `before_id` is not accepted alongside this filter. And `user_profile_ids = []` yields no Workspaces at all, since a list without entries has nothing to match.